**Letter to a Python developer joining a TypeScript codebase**

You already know the tool runner from Anthropic's Python SDK, where `@beta_tool` defines a tool and `@beta_async_tool` does so for the async client. It is the same beta feature here, executing tools when Claude calls them, but TypeScript gives you two helpers, `betaZodTool()` and `betaTool()`. Our C# colleagues use a class called `BetaRunnableTool`.

We follow the recommended route, `betaZodTool()`, since it gives type-safe definitions plus Zod validation. Check that Zod is at 3.25.0 or higher. Here is our transit tool:

```typescript
import Anthropic from "@anthropic-ai/sdk";
import { betaZodTool } from "@anthropic-ai/sdk/helpers/beta/zod";
import { z } from "zod";

const client = new Anthropic();

const nextTramTool = betaZodTool({
  name: "next_tram",
  description: "Get the next tram departure at a stop",
  inputSchema: z.object({
    stop: z.string().describe("Name of the tram stop")
  }),
  run: async (input) => `Next tram at ${input.stop}: 14:05`
});

const finalMessage = await client.beta.messages.toolRunner({
  model: "claude-opus-5-6",
  max_tokens: 1024,
  tools: [nextTramTool],
  messages: [{ role: "user", content: "When is the next tram at Market Square?" }]
});

for (const block of finalMessage.content) {
  if (block.type === "text") console.log(block.text);
}
```

Notice that the helper is not imported from the package root as the client is. In packages without Zod you will see `import { betaTool } from "@anthropic-ai/sdk/helpers/beta/json-schema"` instead. That helper works from JSON Schema and leaves Claude's input unchecked at runtime, so look for validation inside `run` when you read those files.

The ending will also look new. With `await`, the call resolves to the final message, and the answer is in the blocks of `finalMessage.content` whose `type` equals `"text"`, read through `block.text`.